**Saving a screenshot call after a browser action**

Once a menu has been opened with `hover`, your application can capture the viewport and return the picture together with its text acknowledgment. Claude then has the outcome and doesn't need to call `screenshot` separately. The exception is tab management: results for `new_tab`, `list_tabs`, `switch_tab` and `close_tab` can't carry a picture. The extra capture travels as an `image` block, one of only three content types (with `text` and `browser_state`) allowed in a member `tool_result` of the Claude API's browser use tool, `browser_toolset_20260801`.